A missing labor or burden rate can be set in two ways. The user can say "update our labour rate", which records it on the plant's rates page, or can set `MFG_LABOR_RATE` / `MFG_BURDEN_RATE` in the environment. Until then the estimator still gets the work that needs no rate: material at the paid price on a named, dated PO, sourced outside processing and tooling, the shop-load date check, and the setup amortization structure per quantity with its dollar values blocked. The quote completes as soon as the rates are set. Anthropic's Claude for Manufacturing plugin specifies this in its quote-build skill.